Some OpenTelemetry collectors and tracing backends decide where data goes, or what to keep, by looking at resource attributes. An organization that sends Claude for M365 telemetry to such a collector, or that wants each span to show its team or user, can add labels of its own. They appear on the resource of all spans and log records delivered to that collector, while the metrics going to Anthropic do not receive them. The setting that supplies these labels is `otlp_resource_attributes`, which has no effect under a Claude account sign-in.